**Q: ElicitationResult hook in Claude Code. What goes in `matcher`? Tool name?**

The MCP server name, not a tool name. `ElicitationResult` runs after a user responds to an MCP elicitation (a server's request for user input), and Claude Code compares the `matcher` value with the name of the MCP server involved. To run a script on responses going to a server called `issue-tracker`, register it in your settings file with that name as the matcher:

```json
{
  "hooks": {
    "ElicitationResult": [
      {
        "matcher": "issue-tracker",
        "hooks": [
          {
            "type": "command",
            "command": "${CLAUDE_PROJECT_DIR}/.claude/hooks/check-response.sh",
            "args": []
          }
        ]
      }
    ]
  }
}
```

The hook's input JSON also carries the server's name, in the `mcp_server_name` field.